A subtitle-editing tool first lets Claude outline its fixes, then unlocks the caption files once an editor approves. The developer wants Claude to hear that approval from the app itself, without swapping the system prompt.

On a Claude model that accepts system messages, the Claude API takes a `role: "system"` entry inside `messages`, and Claude treats it as the operator speaking:

```json
{
  "role": "system",
  "content": "Plan mode is off. You can edit files."
}
```

It goes after the newest user message. The top-level system prompt never changes, which matters on models with preserved thinking, where editing it can invalidate later thinking.

A system message does not guarantee that Claude complies. During the outline stage, the code that runs the file-writing tool should refuse writes itself, so read-only mode holds whatever Claude attempts.